`claude.ai/oncall` is the page where Claude Tag on-call, the Team and Enterprise feature that puts Claude on call for incident response in Slack, is set up. The same page can be reached by opening **Code** in claude.ai and clicking **On-call** in its sidebar. It shows a single on-call for the whole organization, which means that every person who is able to open the page sees identical settings.